Suppose one Messages API code path has to serve Claude Haiku 5.5, which accepts `thinking.type` `"disabled"` at `high` effort or lower, and Claude Sonnet 5.6, which always thinks. If that code switches thinking off, it breaks as soon as the request goes to Claude Sonnet 5.6. A setting that both kinds of model handle avoids the failure, and that setting is `low` effort. It also leaves Claude able to think about the rare hard request.